**Q: Our signers are often away from their desks. If I send something through the Jotform Sign plugin for Claude, can they sign on whatever device they have, and does the signature count?**

According to its Claude marketplace listing, yes on both points. The listing says the Jotform Sign plugin sends documents for "secure, legally binding e-signatures," and it says documents can be signed and completed "from any device." An e-signature is a signature made electronically on the document. The descriptions of the signatures as secure and legally binding are the listing's own claims about the product. On the device question, the listing makes the point twice, once in its overview, where it mentions e-signatures "that work on any device," and again among its key features.